**Q: What can I choose once the clinical-trial-protocol-skill has finished drafting the protocol sections?**

After Step 4, the clinical-trial-protocol-skill (anthropics/life-sciences repository) presents its Protocol Completion Menu with three options.

1. **Review Protocol in Artifact.** The workflow pauses so you can open the section files, and it waits for further instruction.
2. **Concatenate Final Protocol (Step 5).** Claude reads and follows `references/05-concatenate-protocol.md`, which joins all section files into the final document, and then continues to the Final Summary.
3. **Exit and Review Later.** The skill displays "✓ Protocol sections saved. You can resume with Step 5 anytime to concatenate." and exits gracefully.

Choosing the third option leaves the sections saved and Step 5 available for a later session.